# Claude Code: What It Is and How a Session Begins

Claude Code is an agentic coding tool from Anthropic. The README of the GitHub repository anthropics/claude-code describes it as a tool that "lives in your terminal, understands your codebase, and helps you code faster." It names three kinds of help: executing routine tasks, explaining complex code, and handling git workflows. All three are driven through natural language commands, so the developer states a request in ordinary words.

Although the terminal is described as its home, Claude Code is available in three places. A developer can use it in the terminal, use it in an IDE (an integrated development environment), or call on it by tagging @claude on GitHub.

Starting Claude Code from the terminal takes two steps once it is installed. The developer first navigates to the project directory and then runs a single command there:

```bash
claude
```

The README also points to plugins for Claude Code. Anthropic's own Claude Code plugins are developed in a GitHub repository of their own, anthropics/claude-plugins-official, at https://github.com/anthropics/claude-plugins-official. Someone looking for the development of those plugins goes to that repository, and the README additionally refers readers to a plugins directory for more about plugins.